Tomasz is about to compare two versions of an agent: one where his app runs every function Claude asks for, and one where Claude writes code that calls those functions. He assumes that the simple version would be written without any beta setting, and he is unsure where such a setting goes.

In the Anthropic Python SDK, the beta name is passed in the `betas` list of `client.beta.messages.create`. The Claude Cookbook tutorial on programmatic tool calling (November 24, 2025) enabled `advanced-tool-use-2025-11-20` this way, and it did so even in its traditional tool calling baseline, the version with a model round-trip for tool calls:

```python
response = client.beta.messages.create(
    model="claude-sonnet-4-6",
    max_tokens=4000,
    tools=tools,
    messages=messages,
    betas=["advanced-tool-use-2025-11-20"],
)
```

To reproduce that baseline, Tomasz keeps the `betas` argument in his simple version too.